Jonas develops a desktop assistant that acts as a Model Context Protocol (MCP) client. Long ago he added an extra code path for servers that might ask for model output or user input out of the blue, and he now wonders what a stricter server rule means for his app.

SEP-2260, an MCP proposal created 2026-02-16 and marked Final, requires no changes from client implementers. Clients should already handle sampling requests (for LLM assistance) and elicitation requests (for user input) in the context of their own outbound requests. A client that currently supports out-of-band requests, as Jonas's does, may be able to simplify its implementation, because servers must not send these requests standalone. If such a request does arrive with no associated outbound request, the client SHOULD answer with a `-32602` (Invalid Params) error. The current MCP specification is authoritative for later changes.